**When I use Claude Code in the cloud, where do the commands actually run? And I'm a bit nervous: is my GitHub token sitting in that environment?**

By default, a Claude Code cloud session executes its shell commands and file edits in an isolated virtual machine that Anthropic manages. Two proxies surround it. A network proxy enforces a default allowlist. A separate proxy keeps your GitHub token outside the sandbox and issues scoped credentials that the session uses for repository access inside it.

That describes the default only. If your organization routes sessions to a self-hosted environment, they run on infrastructure the organization provisions, and isolation, egress control, and git credentials become that deployment's responsibility.